Engineers at a bank tell their counsel, Viktor, that they have trained a purchased chatbot further on the bank's own data and given it a new brand name. He had regarded the bank as simply a user of the tool. The ai-inventory skill in Anthropic's claude-for-legal ai-governance-legal plugin raises a dual-role flag here.

The skill warns that a deployer, meaning an organization using a system under its own authority, may become a provider of the modified system if it substantially modifies a vendor system. Its examples are fine-tuning on one's own data, changing the intended purpose and rebranding. Claude is told to call this out whenever the user describes any modification beyond configuration, with this tag:

```
[verify against current AI Act text — Article 25, provider obligations and substantial modification]
```

The wording is "may become", and Viktor verifies the outcome against the EU AI Act.